**Opening a site for `web_fetch` opens it for sandbox code too**

Letting an agent read `help.example.com` through web fetch has a side effect in a `limited` environment of Claude Managed Agents (beta): code running in the sandbox can reach that host afterwards. One list serves both purposes. It also decides what a web tool may return when the tool carries no domain list, since pages and results then come only from listed hosts. That shared list is the environment's `allowed_hosts`. Give each web tool its own `allowed_domains` in addition to it.